Anthropic's Boris Cherny, creator of Claude Code, offered a general claim about engineering productivity during his Office Hours conversation with Spotify's Niklas Gustavsson. He said that productivity in engineering is always about investing in infrastructure. In his words, "It's not about working more hours, it's about just making the infrastructure better and better." He presented the automation of quality practices as one more example of this pattern.